**Q: Which fast mode reason codes in the TypeScript Agent SDK point to the account or the organization?**

Four values of `fast_mode_disabled_reason`, the `SDKResultMessage` field that names the check blocking fast mode (Claude Code v2.1.219 or later), belong to that group:

- `free`: the account lacks the paid subscription or usage credits that fast mode requires.
- `extra_usage_disabled`: the account has usage credits switched off.
- `preference`: fast mode has been disabled by the organization.
- `model_not_allowed`: the organization's `availableModels` allowlist doesn't include the fast mode model.

Be careful with `model_not_allowed`, since it has a second meaning. Claude Code also reports it when the provider refused fast mode for the model that the session uses.